More time for higher-order work is what Bethany Miles, Chief AI Officer of Advantage Solutions, wants for herself and for CEO Dave Peacock. Her method is to hand day-to-day execution in the CEO office to a working assistant. Anthropic's case study on Advantage reports that she is building that assistant out of Claude Cowork, which offers agentic capabilities for non-technical knowledge work.